An options-first prompt for Claude Opus 4.8 is the approach to use if you previously relied on `temperature` for design variety. It has the model describe several visual directions, wait for the user's pick, and implement only the chosen one. The directions it produces differ meaningfully across runs. In this example, each of the four proposals lists a background hex, an accent hex, a typeface and a one-line rationale:

```text
Before building, propose 4 distinct visual directions tailored to this brief (each as: bg hex / accent hex / typeface — one-line rationale). Ask the user to pick one, then implement only that direction.
```